**Q: Does the ticket-triage skill in Anthropic's customer-support plugin look for duplicates before it sends a ticket to a team? I think it does, but I don't know where it looks.**

It does. The skill tells Claude to check available sources for duplicates and known issues before routing, and it names three. The support platform is searched for similar tickets that are open or recently resolved. The knowledge base is checked for known issues or existing documentation. The project tracker is checked for an existing bug report or feature request. The skill writes these as the placeholders `~~support platform`, `~~knowledge base` and `~~project tracker`. After that check, Claude is told to recommend a team or queue based on the ticket's category and complexity.